# How to convert a stateless Claude chat loop to message threads

Stateless code for the Claude Messages API posts the entire history on each turn. A message thread, a beta feature, moves that history to the server for a short time so that later calls carry only what is new. The endpoint is still `POST /v1/messages` and the response is still an ordinary message. The conversion adds one request field, `thread`, and takes four steps.

**1. Add the beta header everywhere.** Put `message-threads-2026-08-12` in `anthropic-beta` on each call in the thread. Sending it on the opening call alone is not enough.

**2. Mark the first call as a create.** Leave the body as it was, with full `messages`, `system` and `tools`, and add the field. The API files the conversation, Claude's reply included, under the response `id`.

**3. Shrink every later call.** Send the messages added since the previous response and point to that response's `id`. Omit the `system` and `tools` keys altogether, because either one returns a 400 even when its value is `null`.

```python
def build_body(model, system, tools, history, new_messages, last_id):
    body = {"model": model, "max_tokens": 1024}
    if last_id is None:
        body.update(system=system, tools=tools, messages=history,
                    thread={"type": "create"})
    else:
        body.update(messages=new_messages,
                    thread={"type": "continue", "previous_message_id": last_id})
    return body
```

**4. Stop echoing Claude's reply.** Stateless loops append the assistant message and resend it. The thread already holds that reply, and a continue request that opens with the previous response returns an error. In the Python function above, `new_messages` normally begins with a `user` message: the person's next turn, or the `tool_result` blocks that answer Claude's `tool_use`. The reply still belongs in `history`, your local copy.